Marisol maintains her company's billing service. Her pull request shows a passing check, yet GitHub still says an approving review is required. She had assumed that Claude would supply that review.

The check comes from Claude Approvals, which reports who still has to approve a pull request, following the repository's policy file, `.claude/approvals.yml`. Its title reads **Passed; no approval from Claude**: the check passed, but Claude posted no approving review. Because GitHub requires an approval on her branch, Marisol asks a teammate to approve.

To learn why Claude didn't approve, she looks for causes such as these:

* A rule says `claude: comments`.
* A changed file has no rule, or is a symlink, a submodule pointer, or a `.gitattributes` file.
* `claude[bot]` opened the pull request, and the Claude Approvals GitHub App isn't installed and linked.